**"What CMEK covers on Claude Enterprise"**

"What CMEK covers on Claude Enterprise" is the page that lists the features that are off or changed under CMEK, short for customer-managed encryption keys, which are an organization's own encryption keys. The Claude changelog entry announcing that Unified Claude works with CMEK pointed readers to this page. That announcement was for eligible organizations that have set up CMEK, and the entry itself did not name the affected features.